**A Python helper that returns once a batch ends**

Since Claude's Message Batches API works asynchronously, creating a batch hands back a status of `in_progress`, not answers. A program that needs the answers can check once a minute and continue when the status turns to `ended`. It needs the batch `id`, found in the create response or through the batch list. Each check is a call to `client.messages.batches.retrieve`:

```python
import time

import anthropic

client = anthropic.Anthropic()

def wait_for_batch(batch_id):
    while True:
        message_batch = client.messages.batches.retrieve(batch_id)
        if message_batch.processing_status == "ended":
            break
        time.sleep(60)
    return message_batch

print(wait_for_batch("msgbatch_01HkcTjaV5uDC8jWR4ZsDV8d"))
```